A developer at a furniture retailer already has an agent token from his server, but he does not know how to show the customer's page inside the dashboard where agents read case details. The co-browsing guide in the partner-built Zoom plugin (anthropics/knowledge-work-plugins) embeds the agent side of a Zoom Cobrowse session as an iframe. The portal page holds an iframe with the id `cobrowse-frame`, and once the agent's token arrives, the script points that frame at Zoom's desk template and passes the token as the `access_token` query parameter:

```javascript
const { token } = await response.json();

const iframe = document.getElementById("cobrowse-frame");
iframe.src = `https://us01-zcb.zoom.us/sdkapi/zcb/frame-templates/desk?access_token=${token}`;
```

The token is the agent's, requested from the app's `/cobrowse-token` endpoint with `role: 2`. In the example, the frame sits below the case number and customer name on the dashboard.